A polling job at a patent-search product has shown no change for an engineering consultancy that applied to Anthropic. The developer assumes that Anthropic is still deciding and that a refusal would have shown up in the response.

Neither assumption is safe under Enterprise Frontier Safeguards (EFS). For a customer who applies to Anthropic, the `storage`, `cmek` and `human_review_exemption` features on the user profile all become `active` after two events: Anthropic approves the customer, and the customer accepts the EFS terms in the Verification Portal. An approved consultancy that hasn't accepted the terms yet won't show them as `active`.

A retrieved user profile (`GET /v1/user_profiles/{id}`) also might not show a decline. The platform therefore asks the customer where their application stands, and continues to serve them as a customer without EFS while it waits.